While debugging a price-comparison agent, Lucas sees a page capture in his trace that he can't account for. He wants to know who asked for it: the model itself, or something acting for the model.

Browser tool-use blocks in the Claude Messages API carry a field that answers this question. It is named `caller`, its type is `ToolUseCaller`, and it states which party invoked the tool call. There are two possibilities: the model invoked it directly, or a server tool invoked it on the model's behalf.

The field sits next to `type`, `id`, `input`, `name` and `toolset_name`. It appears on `BrowserScreenshotToolUseBlock`, the block behind Lucas's capture, and also on blocks such as `BrowserReadPageToolUseBlock`, `BrowserReadNetworkToolUseBlock` and `BrowserRightClickToolUseBlock`. Logging `caller` with each call shows him where every browser action came from.